**The scenario name (bold lead)**

The bold lead of a "When to invoke" bullet is the scenario's name, and the plugin-dev plugin's agent triggering guide, in its agent-development skill, wants it to be a short noun phrase identifying the situation type. Names it counts as good are "User-requested review after a feature lands", "Proactive review of newly-written code", "Pre-PR sanity check" and "PR updated with new logic". It rejects "Normal usage" as not specific and "User needs help" as vague.